Effort is the Claude API control for how much the model works, expressed in tokens spent. Those tokens include thinking, text and tool calls, and the proportions among the three differ from one model to another. At a lower level the model gives up some capability in exchange for fewer tokens. Each call becomes shorter as a result, while output speed, the rate at which tokens are written, remains about where it was.